**The stand-in update and Resumable Messages**

A stand-in progress update is a final `thinking` block that takes the place of unfinished work in a Claude API response (beta; supported models include Claude Opus 5.6). It can appear when the response stops on `max_tokens`, `model_context_window_exceeded` or `stop_sequence` shortly after a tool call or result. With thinking `display` set to `"updates"` or `"summarized"`, its text is exactly `This part of the response was interrupted before it finished.` Under `"omitted"` it is empty. Turning on Resumable Messages means the response has no such block.